When data is not allowed outside your network, the agent's files and running processes have to stay on machines you control. Claude Managed Agents (beta) offers the self-hosted sandbox for this case, with your worker program executing the tool calls. Check what those calls return, though: if a command prints a file's contents as its result, that text reaches the Managed Agents service.